**`WebSearchToolResultBlock` and `WebSearchResultBlock`**

These two similarly named block types both appear in a Claude API response after Claude uses the built-in web search tool. `WebSearchToolResultBlock` contains the search results. `WebSearchResultBlock` represents one individual result and has a title and a URL. Since a single search returns multiple results, the first name refers to the set of results and the second to an entry such as one page from nih.gov.